Image inputs have a higher resolution and a higher token cost on Claude Fable 5.2 than on Claude Opus 4.6 or earlier. A Messages API application migrating from one of those older Opus models has two tasks if it sends images. It budgets for the added resolution and token cost, and it updates any code that rescales coordinates. The step belongs to the "Claude Opus 4.6 or earlier" group, so it also applies to Claude Opus 4.5 and Claude Opus 4.1 projects. Applications that send no images can skip it.